`mcp__claude_ai_<server>__<tool>` is the name format that Claude Code gives to tools from claude.ai connectors that it fetches itself. The name opens with `mcp__claude_ai_`, continues with the server name, and ends with a double underscore and the tool name. Because a Claude Code permission rule matches one MCP tool by its full name, this is the form a rule for such a connector tool uses.